**Status column in the latency options table: pass/fail, right?**

No, two values aren't enough. When you run a measured latency search on a Claude API workload (many candidate changes compared on an eval), the options table lists every lever, meaning each speed-up you considered, and the Status of each row is exactly one of these four:

- kept
- dropped
- can't tell
- not tried

A pass/fail scheme would lose the last two. "Can't tell" is a status in its own right, separate from both kept and dropped. "Not tried" covers levers that never ran, and it always comes with a reason, such as "not available" or "out of budget".